The project chat in Claude Security is where you correct a finding that describes an attack that isn't possible in your environment. Tell Claude why the finding is wrong and ask it to update the threat model, which it uses to decide what to flag and how to rate it. Such findings occur because Claude writes the threat model from your code, so it can miss deployment context and patterns your company has accepted. Claude Security is in beta for Enterprise plans.